Couples using a wedding-planning site get venue brochures pulled into their chat with Claude. The PHP developer has been hunting for a function he can register to tweak each tool output just before it is sent, so that the brochures get cached.

No such callback exists in the Claude PHP SDK's tool runner, the beta helper that runs tools and appends their results automatically. The auto-generated `tool_result` block cannot be mutated. To add a field such as `cache_control`, which enables prompt caching, he builds the results himself and pushes them:

```php
$runner->pushMessages(
    ['role' => 'assistant', 'content' => $message->content],
    ['role' => 'user', 'content' => $toolResults],
);
```

`$toolResults` is his array of hand-built `tool_result` blocks. Calling `pushMessages()` flags the runner's state as mutated, so the runner skips its own automatic append for that turn.